**Briefing: Anthropic's "Claude Code for Data Engineering" webinar**

*What it is.* "Claude Code for Data Engineering" is a webinar from Anthropic, offered on demand on claude.com. Its subject is internal practice: how Anthropic's own data engineering team hands much of its reactive work to Claude. The session walks through the failure modes to watch for and demos the Claude Code workflows that the team uses every day.

*The problem it starts from.* The webinar opens with the observation that data engineers are well acquainted with fire drills, meaning urgent and unplanned problems. It gives three examples:

1. A pipeline breaks, but no one knows why, and no one knows what is impacted downstream.
2. A user reports that data is stale, and tracking down the upstream failure takes hours.
3. The value of a KPI (key performance indicator) changes, and the reason is buried under 3 simultaneous PRs (pull requests).

*The stated purpose.* Anthropic presents the handoff to Claude as a way to change where engineers spend their time. With Claude taking on much of the reactive load, engineers are freed for the higher-level architecture that prevents these issues in the first place.

*First item on the syllabus.* The webinar's list of learning outcomes begins with triage, the sorting of incoming problems by what needs attention. Viewers are taught how to design a Claude-powered triage workflow that does three things: it aggregates operational signals, it filters out noise, and it makes the action items clear.